**Q: First time trying this. I commented `@claude` on a pull request and nothing happened at all. Where do I start looking?**

Silence from the Claude Code GitHub Action has a short list of things to rule out:

1. The Claude GitHub App must be installed on this particular repository.
2. Workflows have to be enabled for the repository.
3. Your API key or OAuth token needs to be saved in the repository secrets.
4. The person who wrote the comment needs write access to the repository. Some exceptions apply to who can trigger runs, but write access is the general rule.

Reread the comment as well. It must include `@claude` as a complete word, so `/claude` and `@claude-bot` won't get a response.